A language-flashcard web app is being built by an agent across many sittings. In session nine it adds audio playback, reads through its code, and finds nothing wrong. The flip-card button has been dead since session six.

For agents that span multiple sessions with the Claude API's computer use tool (`computer_toolset_20260801`, available on Claude Opus 5.5), end-to-end verification should run at the start of each session, not only after implementation. Browser-based checks catch regressions from prior sessions that code-level review alone misses. The developer can make this the opening instruction:

```text
Before changing anything, open the app in the browser, create a deck, flip a card and finish a review. Report anything that is broken.
```

Anthropic's engineering article "Effective harnesses for long-running agents" (https://www.anthropic.com/engineering/effective-harnesses-for-long-running-agents) covers the approach in detail.